A freelancer builds an itinerary bot for a sailing school under her own account, then delivers it with some in-progress conversations. The school continues them from its unrelated account. No request fails, so nobody suspects that anything was lost.

Something was. Thinking blocks from Claude Fable 5.2 and Claude Mythos 5.2 work only in the account that produced them or in an account linked to it. If another account sends one, the API removes the block before the model receives it, and the request still succeeds.

On the Claude API and Claude Models on Google Cloud (Google managed), the school can make these drops visible by sending the beta header `thinking-binding-controls-2026-08-01`. The response then lists each dropped block in `input_transformations` with:

```
reason: "organization_binding_mismatch"
```